**Can't refresh after a permissions cleanup**

An engineer on a warehouse inventory platform tries to refresh the company's linked Google Cloud project in Anthropic's Verification Portal and can't. A month earlier, a colleague pruned permissions and removed Anthropic's read-only access to the project's basic details and its IAM policy.

That read-only access is the verification access granted when the project was linked. Removing it is allowed at any time, and the project stays linked. The cost is that, for an AWS account or a Google Cloud project, you can't refresh the linked account until you grant the access again. On AWS, the equivalent access is the role named `AnthropicVerification`.

The fix is to restore what was removed. She asks the Google Cloud project owner to grant the verification access again, and then she refreshes the linked account in the portal.